A QA tester at a pet supply company compares the tool lists from two setups of the merchant agent in Anthropic's repository anthropics/commerce-agents. One list has an extra entry for running analyses, and she is about to file a bug.

The difference is expected. In the `merchant_agent` package, `tools/registry.py` holds the tool contracts in a fixed order, and it adds `run_analysis` only when `enable_analysis` is set. Checking that switch in each setup explains the mismatch.

Her next test concerns what the agent displays. The payload schemas for the three built-in presentation tools are in `tools/presentation.py`. Chips are not defined there; they are in `commerce_common`, so that is where she looks for them.